**Letting a user pick an Agent Skill directly**

Sometimes a user already knows which Agent Skill a task needs and should not have to wait for the model's judgment. Agents and tools that implement Agent Skills should therefore give users a direct way to activate one. Most often the user types a slash command such as `/skill-name` or a mention such as `$skill-name`, and the agent's harness, the software that runs the model, catches it. The implementer is free to define a different syntax. This path is called user-explicit activation, in contrast to model-driven activation.